Before approving any apply, the reviewer at a home-repair marketplace wants an inventory of what a downloaded infrastructure file will add to the company's Google Cloud project. The developer of its quoting assistant has to write that list.

The file is `customer-bucket-setup-gcs.tf`, the Terraform setup file from the Claude Console for customer-owned storage. That feature belongs to Enterprise Frontier Safeguards (EFS, in beta) and keeps a workspace's Sealed Safety Data in the customer's own cloud account. Applying the file creates four kinds of resources:

- the bucket itself
- a Cloud KMS key at the `HSM` protection level, which encrypts the bucket
- custom roles
- grants to Anthropic's accounts

The file also prepares the bucket to hold Transcripts and Safety Cases. Because the key is `HSM`, the organization's `constraints/cloudkms.allowedProtectionLevels` policy has to allow that level, and the bucket name should be new since the file creates the bucket.